Claude Code is best started on smaller tasks to build confidence, Anthropic recommends in its article "What are the key benefits of transitioning to agentic coding for software development?" The suggested first jobs are adding error handling to an API endpoint, refactoring a complex component, or writing tests for uncovered code. As developers experience its capabilities firsthand, Anthropic expects them to expand to more complex operations like cross-cutting refactors and architectural improvements.